**How to upload a new version of a skill with curl on the Claude API**

These steps add a version to an existing skill through the Claude API's Create Skill Version endpoint, `POST /v1/skills/{skill_id}/versions`.

1. Put the identifier of the skill you are updating in `SKILL_ID` and your API key in `ANTHROPIC_API_KEY`.

2. Review the skill's SKILL.md file before uploading. The API extracts the new version's `description` from the SKILL.md file in the upload, so that file decides what the returned `description` field says.

3. Send the request to `api.anthropic.com`, replacing `/path/to/file` with a file from the skill:

```bash
curl https://api.anthropic.com/v1/skills/$SKILL_ID/versions \
    -H 'Content-Type: multipart/form-data' \
    -H 'anthropic-version: 2026-10-21' \
    -H "Authorization: Bearer $ANTHROPIC_API_KEY" \
    -F 'files[]=@/path/to/file'
```

The key travels as a Bearer token in the `Authorization` header, and `-F` attaches the file under the form field `files[]`.

4. Decide which optional headers to include. The endpoint accepts two optional string headers. One is `anthropic-version`, which the command above sets to `2026-10-21`. The other is `anthropic-workspace-id`, which this command leaves out.

5. Read the `SkillVersion` object, the record of the new version that comes back. Check that `description` reflects the SKILL.md file you uploaded, and note the `name` field. That `name` is the Skill's kebab-case slug, and it shows up in two more places: it is the top-level directory of the Skill's mounted files, and it is the base name of a downloaded archive of the Skill.